**Bedrock hosts several models, and hospitals scrutinize AI vendors closely. What made Carta Healthcare choose Anthropic's, and how did it get through review?**

Andrew Crowder, Carta Healthcare's Vice President of Engineering and CISO, gave two reasons in Anthropic's case study on the company. On capability, he said: "While other models were available in Amazon Bedrock, no other model showed the capability for reasoning and understanding we found in Anthropic's models." On review, he said the published research on bias and model alignment "has allowed us to pass rigorous hospital AI reviews." The case study treats the second point as essential, calling clearance by hospital IT and AI review boards a prerequisite for any system that handles patient data.